**The `actor` field of an Academy Enrollment**

`actor` identifies the member in each Academy Enrollment returned by the Claude API's List Academy Enrollments endpoint. An actor of type `user_actor` has `user_id`, a tagged ID prefixed `user_`, and `email_address`, which is null if the member has no verified email address. Check `type` before reading the other fields, because other actor types can be added. The endpoint is for Claude Enterprise organizations without HIPAA readiness enabled and takes an Admin API key with `read:academy`.

```json
"actor": {
  "email_address": "user@example.com",
  "type": "user_actor",
  "user_id": "user_01WxYzAbCdEfGhJkMnPqRsTu"
}
```